A platform engineer at a retailer added the company proxy address to the configuration that her bootstrap server returns to Claude's desktop app. Nothing changed on any laptop, and she cannot find a matching field in the Admin Console either.

In Claude Desktop on 3P, the third-party deployment, both proxy keys are labeled MDM only. They are `egressProxyUrl`, which names one HTTP proxy, and `egressProxyPacUrl`, which points to a proxy auto-config (PAC) file. That label means a key can be set in just two places: an MDM (device management) profile or the local configuration file. Claude Desktop ignores either key when it appears in a bootstrap server's response, which explains her symptom. Neither key is available in the Admin Console.

She needs to move the value into the MDM profile that her laptops receive, or into each device's local configuration file.